**Q: What did Amira Learning want to do next with Claude?**

A: At the time of Anthropic's case study, Amira Learning planned to keep enhancing its AI reading technology, Amira, with Claude's capabilities. The particular aim was training the large language model to exercise more Science of Reading expertise. Ran Liu, Amira's Chief AI Scientist, said, "Developing a Claude model with deep science of reading expertise would be transformative," and noted that it could significantly enhance multiple aspects of the product. The case study presents this as a plan rather than a finished feature.